A payments team at a subscription startup shares one `AGENTS.md` instruction file among all its coding tools. Their tech lead, Marcus, wants Claude Code in particular to plan before touching the billing code, but he doesn't want that rule cluttering the file the other tools read.

Claude Code handles this through a `CLAUDE.md` placed beside `AGENTS.md`. The first line imports the shared file with `@AGENTS.md`, and anything meant only for Claude goes underneath the import:

```markdown
@AGENTS.md

## Claude Code

Use plan mode for changes under `src/billing/`.
```

Claude Code then gets the common instructions from `AGENTS.md` plus the billing rule, while `AGENTS.md` itself stays unchanged for every other tool. Marcus can add further Claude-specific rules under the same `## Claude Code` heading.